**Getting only the answer text from a ReAct agent**

To show just an agent's final answer, without the intermediate reasoning and tool steps, the Claude Cookbook's LlamaIndex ReAct notebook from March 2, 2024 takes one attribute from the object that `agent.chat()` returns. The agent is a Python `ReActAgent` running on Claude Opus 5.5 (`claude-opus-5-5`). With the returned object stored as `response`, the answer sits in `response.response`. IPython's `display` and `HTML`, imported from `IPython.display`, then put it on screen:

```python
display(HTML(f'<p style="font-size:20px">{response.response}</p>'))
```